The quick entry chat shortcut in Claude Desktop on Mac (macOS 12 or later) opens a text box for messaging Claude from any app. It is offered in a prompt that appears the first time the updated version of Claude Desktop is opened. To enable it, check the box for **Turn on shortcut** in that prompt and click "Continue." Double-tapping the Option key then tests that the shortcut works.